Microsoft Foundry does not offer Access Transparency, the Claude Platform feature that writes `anthropic_access` events to the Compliance API when Anthropic personnel view covered content. The feature also does not cover Amazon Bedrock or Claude Models on Google Cloud (Google managed). Those two are partner-operated platforms, and their customers should refer to each platform's own transparency controls. Claude Platform on AWS and Claude Models on Google Cloud (Anthropic managed) are different surfaces, and both are covered.